The demo went well, and now a parking-garage operator wants its Go assistant live by Friday. The developer built it on Anthropic's Go example for the memory tool, the Claude API feature that keeps Claude's files across conversations, and left the example's store untouched.

That store is not ready to ship. The Go, PHP and Ruby examples all use an in-memory store so that they stay self-contained. One part shows the right shape for a handler: it reads the `command` field from the `input` of the `tool_use` block and dispatches on it.

```json
{"command": "view", "path": "/memories/notes.txt"}
```

Two changes are needed for production. The in-memory store gets replaced with the application's own storage, such as a directory or a database. Path validation must also be added, because these demonstration stores skip it, and a real handler has to reject every path outside `/memories`.